Kiosks at a ski resort answer guests' questions over a weak mountain connection. A developer tested a change that trims uploads on follow-up turns, but ran it from a fast office network with a timer that began once the request had gone out. The result showed no gain.

The test hid the effect. A Claude API message thread lets each call after a conversation's first send only its new messages, so the upload of the conversation is the very thing it removes. A timer that starts after sending leaves that upload out, and so does a link much faster than the real one.

For a valid timing, the clock starts before the request is sent, and the measurement runs over production's uplink, here the kiosks' own connection. Whole conversations are timed, with prompt caching on in both versions.